**Briefing: reporting and administration with the Monta plugin for Claude**

**What it is.** Monta appears in the Claude marketplace as a plugin for running electric vehicle (EV) charging infrastructure through the Monta API. Claude reaches that API by way of Monta's hosted MCP server.

**Claimed scope.** According to the marketplace listing, users can list sites and charge points, inspect charges with their cost breakdowns, and pull charger and utilisation reports. The listing also says that users can investigate failed or stuck sessions and manage teams, price groups and webhooks.

**Reporting by charge point.** The /charger-report command serves operators who want figures for each unit. For a given team and period, it pulls the Monta charger report, which shows sessions and kWh (kilowatt-hours) per charge point, and then summarises the result.

**Reporting by session.** A separate command, /charges, displays recent Monta charging sessions for a period. The summary that comes with it has three parts: energy, revenue and failures.

**General questions.** Of the plugin's skills, monta-api is the one with general coverage. It carries the core knowledge needed to work with the Monta API through the Monta MCP tools. Its description says to use it whenever the user asks about topics including Monta itself, EV charge points, chargers, charging sessions, sites, teams, wallets and price groups. Teams and price groups appear both among those topics and among the things that the listing says users can manage.